**Are the incident threads in Anthropic's On-Call Kit repo real outages from some team's chat history?**

No. The anthropics/oncall-kit repository on GitHub includes invented incident threads as test fixtures, stored under `test-fixtures/corpus/threads/`. One of them, `INC-2012.md`, carries the label "FICTIONAL — test fixture" in its heading.

That file reads like a chat log. A bot posts that the `mq-depth` alert is firing, dated 2026-05-05. A responder named Priya Shah then records her investigation steps: the `mq.depth` panel, coordinator logs, and a check on whether a deploy touched the coordinator. She gives the root cause as a queue stalled by lock contention in the coordinator after a burst, notes the fix ("restarted coordinator; drained"), and resolves the incident at `+44m`.